**How the MCP Server Card specification can change**

A breaking change to MCP Server Cards, the Model Context Protocol (MCP) extension for describing remote servers, needs a new extension identifier; backward-compatible changes can be made by the extension's maintainers on their own. These rules are defined by SEP-2133. Since the specification can keep moving after acceptance, anyone building Server Card support should target the current, versioned extension specification. The version reviewed for SEP-2127 (Final, created 2026-01-21) was extension repository snapshot `526201bb`, which is now only historical.